**Where `headersHelper` runs**

`headersHelper`, the command that prints headers for a Claude Code plugin archive download (v2.1.238 or later), runs through `sh`, or through `cmd.exe` on Windows. Its working directory is the configuration directory, which is `~/.claude` or `CLAUDE_CONFIG_DIR`. This holds on a marketplace `url` source and on a plugin entry alike. Give an absolute path or a command on `PATH`, since a relative path resolves against the configuration directory and not the user's project.

```json
"headersHelper": "/opt/bin/mint-registry-token.sh"
```